**How many beta headers does Claude Managed Agents have, and how do I choose?**

*Writing a Go HTTP client by hand, without the Anthropic SDK. Give me the rule.*

There are two, and the endpoint decides which one you send. Managed Agents is in beta. Its memory store endpoints take `agent-memory-2026-07-22`, and the other Managed Agents features, such as agents, environments, sessions and vaults, take `managed-agents-2026-04-01`.

```
# memory store endpoints
anthropic-beta: agent-memory-2026-07-22

# other Managed Agents endpoints
anthropic-beta: managed-agents-2026-04-01
```

On memory store endpoints the memory header replaces the general one, and a memory store request that carries both fails with HTTP 400. Attaching a memory store to a session is a session call, so that request uses `managed-agents-2026-04-01`.